Payroll-prep, a skill in Anthropic's small-business plugin, supports four stored output preferences besides its visual default: docx, md, notion and canva. The first two produce a DOCX or markdown file with the same run sheet content. A Notion page is created via the connector in a named destination and never overwrites anything. A Canva Doc is created via the Canva connector as a new design each run, named with the date, with tables converted to lists. If Notion or Canva is not connected, Claude delivers the visual artifact and says that is why.